**Denied tools vanish from Claude's context**

A tool covered by a deny rule is removed from Claude's context by Claude Code, which means Claude can't report having it. Operators of self-hosted environments (cloud sessions on their own infrastructure; public beta for Team and Enterprise plans) can use that behavior as a test after adding rules against an MCP server such as Anthropic's Claude Code Remote. If the rules took effect, the denied tools won't appear among the tools Claude names. The test itself is short: open a session on that environment and ask Claude to list its MCP tools.